A team manager reviewing a colleague's draft skill notices that half of it is sample inputs and outputs, and she asks whether a clear written description would do the job in less space. The skill-creator skill's output-patterns.md reference, part of the financial-analysis plugin in anthropics/financial-services, gives a reason to keep them. It states that "Examples help Claude understand the desired style and level of detail more clearly than descriptions alone." This is the rationale behind its Examples Pattern, which it recommends for skills where output quality depends on seeing examples and which works by providing input/output pairs. The reference's commit-message sample combines both, with two worked pairs followed by a one-line style rule. If style and level of detail matter for this skill, the pairs belong alongside the description.